**Q: What makes a business function a good place to prove out AI agents?**

The 2026 State of AI Agents Report on claude.com points to three traits: high-volume repetitive work, a need for fast iteration cycles, and clear performance metrics that make return on investment (ROI) measurable. It says four functions share these traits and calls them ideal proving grounds: software development, customer service, marketing and sales, and supply chain, logistics and operations. The share of respondents expecting the biggest impact in these four areas ranged from 44% to 57%. Because those numbers are close together, the report concludes there are multiple viable entry points for agents rather than one dominant use case.